**Anthropic Python SDK 1.1.0**

Version 1.1.0 of the Anthropic Python SDK, dated 2026-08-26, brought three API additions. It added `updates` as a thinking display mode, in beta. It added support for the Organization API endpoints. It also filled in `anthropic-beta` values that had been missing from the SDK. The Organization API endpoints were later announced as generally available in version 1.10.0 (2026-09-30).